`mcp-tunnels-2026-05-19` is the `anthropic-beta` header value, and `org:manage_tunnels` is the scope, with which existing integrations keep calling the Claude Admin API's deprecated Archive Tunnel endpoint (`POST /v1/organizations/tunnels/{tunnel_id}/archive`). The combination continues to work only during the migration window, after which the endpoint will be removed. New integrations should use `/v1/tunnels` on the Claude API with `mcp-tunnels-2026-06-22` and a WIF token carrying `workspace:manage_tunnels`.